`ANTHROPIC_WORKSPACE_ID` names the workspace that a token minted through Workload Identity Federation is scoped to. It matters when the federation rule is enabled for all workspaces or more than one: an exchange without `workspace_id` then fails with `401 authentication_error`, logged in the Claude Console authentication history as `workspace_id_required`.

```bash
export ANTHROPIC_WORKSPACE_ID="wrkspc_..."
```

A raw request sets the `workspace_id` body field instead. With the `ant` CLI, put `workspace_id` in a federation profile and set `ANTHROPIC_PROFILE` to that profile's name.